A sales team may want a pipeline digest to appear in Slack at 8am each morning without anyone asking for it. A Claude skill alone will not do that, since a skill waits for a person to trigger it. The team needs a prompt that is saved once and then run by Claude automatically on a schedule, with access equal to that of any regular task. That feature is the Claude scheduled task.